**Postmortem: a morning summary stopped after a vault was archived**

*Illustrative incident on a self-hosted Claude Managed Agents server.*

**Background.** The summary came from a scheduled deployment, which starts an agent in a new session at set times. Hana had created it with her own sign-in.

**Cause.** During a cleanup, a vault that the schedule used was archived. The server responds to an archived or missing dependency in two ways: it refuses the run, and it pauses the schedule. No further summaries were attempted.

**Why nobody was paged.** The release archive includes a Prometheus rule, `CMAScheduledRunsMissed`, in `monitoring/prometheus-alerts.yaml`. It fires when a scheduled run starts no session. The team had not yet sent the server's metrics to Prometheus, which the rule requires, so it had never been loaded.

**Diagnosis.** The on-call administrator used the server API key to list the runs that had errors, and traced the failure from the error.

**Why recovery waited.** The administrator could read the deployment, and could have paused or archived it. Unpausing it, updating it or starting a manual run was open only to Hana as its creator, and she was offline until noon.

**Actions.**

1. Send metrics to Prometheus, then load `CMAScheduledRunsMissed`.
2. When the alert fires, look for `deployment_id` in the server's log to identify the scheduled deployment.
3. Search the log for `skipped a deployment's scheduled runs` to find skipped runs.
4. After a fix, read the session history. A run is counted as successful as soon as its session starts, even when a later model call fails.